`ANTHROPIC_API_KEY` wins over `ANTHROPIC_AUTH_TOKEN` when both environment variables are set, although some older major versions of the Anthropic SDKs send both headers. As a result, a stale API key causes a 401 `authentication_error` from the Claude API even when the token is valid. Unset the variable that you don't mean to use.